**Decision guide: does Bing Webmaster Tools - Automations.app fit the job?**

Four questions help in deciding whether to use Bing Webmaster Tools - Automations.app, a plugin in the Claude marketplace (claude.com/marketplace/plugins).

**1. What material will the plugin work from?** According to its listing, it works with authorized data or exports. Check that one of the two is at hand.

**2. Is the task one that the plugin covers?**

| Task | Covered? |
|---|---|
| Analyzing search performance on Bing | Yes |
| Diagnosing crawl issues (problems with a search engine fetching pages) | Yes |
| Diagnosing index issues (problems with pages entering the engine's searchable collection) | Yes |
| Prioritizing fixes to sitemaps, the files that list a site's pages | Yes |
| Prioritizing fixes to backlinks, the links that arrive from other sites | Yes |
| Prioritizing content fixes | Yes |
| Tracking rankings | No |
| Submitting URLs | No |

**3. Does the job depend on either excluded task?** Someone who wants to follow ranking positions, or to have URLs submitted, will not get that from this plugin. Someone who has an export and wants to know which sitemap, backlink or content fix should come first is asking for work that the listing names.

**4. Is vendor promotion in the output acceptable?** The marketplace listing discloses that optional vendor promotion for Automations.app services may appear at the end of results. The listing presents this as a possibility rather than as a feature of every result.